A junior developer has cloned his team's infrastructure repository onto a new laptop. He looks for an installer for the component that handles the team's Anthropic organization and wonders what he has to download.

That component is the Anthropic Terraform provider, and Terraform fetches it for him. Running `terraform init` installs the provider from the Terraform Registry for any configuration that uses `source = "anthropics/anthropic"`. He checks that his team's configuration has that line:

```hcl
terraform {
  required_providers {
    anthropic = {
      source  = "anthropics/anthropic"
      version = "~> 0.5.1"
    }
  }
}
```

Then he runs:

```sh
terraform init
```

He needs Terraform 1.0 or later. The address matters too, because `anthropics/anthropic` is the only official source address for this provider, which is in public beta.